**Migration plan: moving user secrets from your own store into vaults**

Claude Managed Agents (beta) lets you register third-party credentials once in a vault, the set of credentials for one end user, and reference it by ID when creating a session. These steps cover a bulk move.

**Step 1: count.** A vault takes no more than 20 credentials, so flag any user whose secrets exceed that.

**Step 2: settle the keys.** MCP credentials are keyed by `mcp_server_url`, and `environment_variable` credentials by `secret_name`. Each key must be unique among a vault's active credentials. Rerunning an import over the same vault returns a 409 for keys that already exist. Choose names carefully, because a key is immutable and changing it means archiving the credential and creating another.

**Step 3: screen the clients.** An environment variable credential is swapped for the real secret at egress, so code inside the sandbox handles only an opaque placeholder. A client qualifies when it sends the value verbatim in a request part enabled by the credential's `injection_location` (`header` or `body`). A client that signs requests with the secret, as AWS SigV4 does, produces an invalid signature. One that checks the credential's format at startup might refuse the placeholder. Self-hosted sandboxes do not yet support this credential type.

**Step 4: narrow the keys.** The agent can do anything an API key allows. Replace broad keys with ones limited to the permissions the agent needs, which reduces the potential damage from unexpected behavior.

**Step 5: test in a session.** A clean import proves nothing about validity, since values are stored as provided and go unchecked until runtime. A bad credential emits an authentication or downstream error, and the session keeps running.